Volunteers at a food bank use a Go tool that sometimes plans a week of deliveries and sometimes just rewords a sign. Its author wants one config option that picks between letting Claude reason and answering without reasoning.

In the Anthropic Go SDK, the `Thinking` field of `anthropic.MessageNewParams` holds an `anthropic.ThinkingConfigParamUnion`. Each variant of the union is a pointer, so the value is passed with `&`:

```go
adaptive := anthropic.ThinkingConfigAdaptiveParam{Display: anthropic.ThinkingConfigAdaptiveDisplaySummarized}
on := anthropic.ThinkingConfigParamUnion{OfAdaptive: &adaptive}

off := anthropic.ThinkingConfigParamUnion{OfDisabled: &anthropic.ThinkingConfigDisabledParam{}}
```

`OfAdaptive` selects adaptive thinking, where Claude decides when and how much to think. `OfDisabled` turns thinking off, though only on models that permit it. Claude Opus 5.6, Claude Sonnet 5.6 and Claude Opus 5.5 answer it with a 400, and Claude Opus 5 accepts it only at effort `high` or lower. On the three always-thinking models, the tool lowers `Effort` under `OutputConfig` for simple jobs.